**How do I send something to a Managed Agents session?**

*I created a session in Claude Managed Agents. What do I call to talk to it?*

You send it events. A client communicates with a session through `POST /v1/sessions/{id}/events`, where `{id}` is the session's ID. The Python SDK exposes that endpoint under the beta namespace as `client.beta.sessions.events.send`, which takes the session ID and an `events` list. Each event carries a `type`. This example sends a `system.message`, an event that appends system-level context on models that support it, such as Claude Opus 4.8:

```python
client.beta.sessions.events.send(
    session.id,
    events=[
        {
            "type": "system.message",
            "content": [{"type": "text", "text": "Prefer short answers."}],
        },
    ],
)
```

User messages, interrupts and tool results go through the same endpoint.